Claude Sonnet 5 and Claude Mythos Preview both use adaptive thinking when a Claude Messages API request has no `thinking` field, but they treat two `thinking.type` values in opposite ways. Sonnet 5 accepts `"disabled"`, which turns thinking off, and returns a 400 error for `"enabled"`. Mythos Preview returns a 400 error for `"disabled"` and accepts `"enabled"`, which gives extended thinking against a token budget set in `budget_tokens`.